"A prompt tweak can't matter that much," says Raj, a tech lead reviewing a proposal to speed up a claims tool. His colleague wants to tell Claude to reply with only a decision and a reason.

Measured results favor the colleague. The Claude Cookbook "Latency Optimization on the Claude API" (November 2, 2026), whose baseline model was Opus 5.5, had the model decide the same insurance claim two ways. The free-form write-up took 46.4 seconds and 4,913 output tokens, of which 2,083 were thinking. Adding "Respond in exactly two lines and nothing else:" and the format (a decision and a one-sentence reason) to the system prompt brought that to 4.9 seconds and 433 output tokens, with 296 thinking. That was 41.5 seconds sooner. The drop in thinking showed that a shorter requested answer means shorter reasoning. Latency varies with service conditions, so Raj's numbers may differ.